Educators who set AI-enhanced assignments face more content than before, and handling it takes a strategic approach. Selective sampling of student work is one option, and so are lightning round conferences, an emphasis on peer review and detailed rubrics. These four strategies for managing increased volume come from the Teaching AI Fluency course on Claude Academy.